**GPU resource name, labels and taints in Route B**

`nvidia.com/gpu` is the GPU resource name that Binder Gauntlet's Route B on Kubernetes assumes the device plugin advertises, unless the platform team says otherwise. Route B, which submits GPU steps as batch Jobs, also needs the node labels and taints of the GPU pool. These become each Job's `nodeSelector` and `tolerations`, and they vary by cloud and by site. A user whose role may read nodes can see them with this command, and anyone else has to ask.

```bash
kubectl --context <ctx> get nodes --show-labels
```